**Four uses of frontier models in vulnerability work, compared**

Anthropic's guidance "Preparing your security program for AI-accelerated offense" describes several places where a frontier AI model can take on security work. Four of them differ in what the model does and in the conditions Anthropic attaches.

| Use | What the model does | Condition or requirement |
|---|---|---|
| AI vulnerability scanning | It scans your own code and systems. | It needs an isolated agent, a verification step to filter noise, and a path into existing triage. |
| Triage | It deduplicates findings against an existing backlog, estimates exposure, and drafts remediation tickets with affected code paths pre-identified. | The exposure estimate draws on the model's knowledge of your assets. |
| Patch generation | It can usually propose a patch for a static analysis (SAST) or scanner finding. | Review is still needed. |
| AI upgrade automation | It can test a patch to confirm the exploit path is closed, and can automate accepting an upstream patch. | Testing the patch applies when the report is clear and thorough, maybe even with a proof-of-concept. |

The reasoning differs in each case. Scanning rests on using the same kind of model an attacker would use, before the attacker does; Anthropic says an LLM can do this today and calls it the one thing to implement from its "Find bugs before you ship them" advice. Triage is a bottleneck because it requires expert review and classification.

Patch generation saves time by changing the developer's job from "understand the bug and write a fix" to "verify a proposed fix is correct," which Anthropic says is faster. Upgrade automation builds on frontier models being increasingly capable of generating patches to include alongside vulnerability reports, and it covers validating that an upgrade doesn't break tests or internal systems.